**Q: For ralph-loop to finish, is it enough that Claude says something roughly like my completion phrase somewhere in the conversation?**

No. The ralph-loop plugin's `hooks/stop-hook.sh` requires an exact match with the `completion_promise` field of `.claude/ralph-loop.local.md`, and it checks only the last assistant message. It reads `.transcript_path` from the hook input with jq, takes the last `"role":"assistant"` line, joins its text content, and uses perl to extract the text between `<promise>` and `</promise>`:

```bash
TRANSCRIPT_PATH=$(echo "$HOOK_INPUT" | jq -r '.transcript_path')
LAST_OUTPUT=$(grep '"role":"assistant"' "$TRANSCRIPT_PATH" | tail -1 | jq -r '.message.content | map(select(.type == "text")) | map(.text) | join("\n")')

if [[ "$COMPLETION_PROMISE" != "null" ]] && [[ -n "$COMPLETION_PROMISE" ]]; then
  PROMISE_TEXT=$(echo "$LAST_OUTPUT" | perl -0777 -pe 's/.*?<promise>(.*?)<\/promise>.*/$1/s; s/^\s+|\s+$//g')

  if [[ "$PROMISE_TEXT" = "$COMPLETION_PROMISE" ]]; then
    echo "✅ Ralph loop: Detected completion"
    rm "$RALPH_STATE_FILE"
    exit 0
  fi
fi
```

On a match it prints the message, deletes the state file and exits 0. An empty or "null" promise skips the check.